Adding an encryption key and attaching it can be done through an API when the organization is on Claude Platform. This concerns customer-managed encryption keys (CMEK), where Anthropic encrypts certain stored Claude data with a key that the organization holds in its own cloud key service. For a Claude Platform organization that wants to make these changes with API calls, the interface to use is the Admin API.